After years of AWS work, a developer joins a fitness coaching app whose infrastructure lives on Google Cloud. Asked to bring the app's Claude setup under Terraform, she expects to supply an account number and a region, as she would for AWS, and is unsure what replaces them.

For Claude Models on Google Cloud (Anthropic managed), the Anthropic Terraform provider needs three arguments, all of them required. `platform` takes the value `"google_cloud"`, `google_cloud_project` holds the ID of the Google Cloud project, and `workspace_id` holds the ID of the workspace to work in.

```hcl
provider "anthropic" {
  platform             = "google_cloud"
  google_cloud_project = "my-project-id"
  workspace_id         = "wrkspc_01AbCdEf23GhIj"
}
```

She writes `workspace_id` even when she uses the Default Workspace, because the argument is required on this platform. The provider authenticates with Google's Application Default Credentials, and the account behind them needs an IAM role on the project.